Debugging a patent-abstract summarizer, an engineer decides that she wants content in her Claude traces. Her observability platform limits how much it accepts, and the documents that she sends to Claude are long.

Two settings on her Claude OpenTelemetry destination, the endpoint that receives the API's spans, handle this. **Span content**, in the **Traces** section, is either **Metadata only** or **Full content**. Once she picks **Full content**, an optional **Maximum content size in MB** is available under **Advanced** in the same section. It sets the most content that the Claude API sends in each span.

The Claude Console fills in a value based on the **Provider** that she selected, and she can change it to fit what her platform accepts. Leaving the field empty makes the API send as much as it allows.